An appliance-repair chatbot places the same 200,000-token set of service manuals ahead of every technician's question. Its developer sees Claude Opus 4.7 billing that unchanged text at $5 per million tokens each time, which comes to $1.00 per question before any output.

Prompt caching suits repeated input like this: the content is written to a cache and later read back at a lower price. Claude Opus 4.7 has three caching rates, per million tokens (MTok):

- 5-minute cache write: $6.25
- 1-hour cache write: $10
- Cache read: $0.50

For the manuals, a 5-minute write costs $1.25, a 1-hour write costs $2.00, and each read costs $0.10. Both writes cost more than ordinary input, so the saving comes from the reads. The $0.50 read rate belongs to Claude Opus 4.7; cache read prices differ by model.